Daniel teaches an evening course on technology and society. A student asks why an AI company known for safety research would release a product that looks for weaknesses in code, and who was meant to get it first.

The product is Claude Security, which scans a codebase the way a security researcher would, validates each finding, and generates a targeted patch that can be worked through in Claude Code. Anthropic says that Claude Security connects to its safety research. It also says that it built for defenders first and put these capabilities in defenders' hands first.

Daniel presents both points to the class as Anthropic's own account. For the company's reasoning, he points the student to Anthropic's on-demand webinar "Claude Security: Putting Claude to Work for Defenders", where one topic, "Why Anthropic built this", covers the link to safety research and why defenders came first.